**Q: Is there a cutoff for what my key covers in Anthropic's CMEK, or does it cover everything in storage?**

There is a cutoff, and it's the moment your key takes effect. With customer-managed encryption keys (CMEK), your key protects only the data written after that point. Anything stored earlier, including prior chats, files, and sessions, isn't re-encrypted and stays under Anthropic's key.

Picture two files, one uploaded the week before your key took effect and one uploaded the week after. The first remains under Anthropic's key, and only the second is eligible for yours. Which kinds of data your key protects also depends on the product you use.